Admin permissions on Claude Enterprise custom roles delegate areas such as billing or privacy, but several areas lie outside them. They don't cover API key management, workspace settings, or Claude Console administration. They also leave out Compliance API settings, security-key administration, and the choice of which capabilities are enabled at the organization level. All of these remain available only to Owners and Primary Owners.